A credential or a domain of a Claude Tag bundle can be changed with `update` in Anthropic's Rust SDK, because `credentials()` and `domains()` both carry `create`, `retrieve`, `update`, `list` and `delete`. A bundle's target has no such call: code can add a target, fetch it, enumerate targets and remove one, but no method updates it. The beta sub-resource with this four-method set is `client.beta().organization().claude_tag().bundles().targets()`.

```rust
// params is a TargetDeleteParams
client.beta().organization().claude_tag().bundles().targets().delete(params).await
```